**A token that worked earlier is now rejected**

Expiry and revocation both stop a credential from working, and an invalid credential fails in the same manner. In all three cases the remedy is to obtain a new credential, which on Claude Platform means a new access token for flagged messages. When you try to read a flagged message through the Safety Cases API with such a credential, the status that signals the problem is 401.